**The parts of a Claude plugin**

A Claude plugin is a group of files that can teach Claude how to do a specific job. It encodes a team's methodology, its workflows and its tool connections. Plugins are available on all paid plans: Pro, Max, Ultra, Team and Enterprise. A plugin can include three kinds of components, and Claude builds the right combination from the user's description.

*Skills* hold the knowledge and workflows that shape how Claude works. A skill can be as small as a few lines on a formatting preference, or it can be a detailed methodology covering a full review framework or a structured workflow. There are two ways a skill comes into play. Claude reads each skill's description and draws on the skill when it matches the work at hand, or the user types / in the prompt and picks the skill from the slash menu.

*Connectors* link Claude to tools. With them, Claude can pull what it needs in the middle of a workflow and write results back. The user can direct Claude to search broadly across a connected tool or to look in one specific place, whichever the workflow calls for. Connectors are optional, because a plugin still works when the user uploads data manually or describes the situation.

*Sub-agents* are specialized helpers for complex tasks. Each has its own focus and a fresh context window, and they can run in parallel or in sequence. One sub-agent might research a company while a second pulls data from the CRM and a third scans Slack for context.